Noor builds an MCP (Model Context Protocol) server for a logistics company and has sketched a way for it to hand step-by-step workflow instructions to AI agents. Comment threads have given her scattered feedback, and she would rather talk the design through live with people who work on the same problem.

The place for that is the Working Session of the Skills Over MCP Working Group, the group that defines how agent skills (rich, structured instructions for agent workflows) are discovered, distributed and consumed through MCP. The session is held weekly on Tuesdays and lasts 60 minutes. Its purpose is technical discussion, pattern evaluation and proposal review, which matches what Noor wants, and it is open to all participants. She can find the meeting at meet.modelcontextprotocol.io.